**Q: Zoom QSS data: how does it arrive, how often, and how long is it kept?**

It arrives as webhook events. The QSS monitoring use case in the partner-built Zoom plugin for Claude gives the frequency of Zoom's Quality of Service Subscription (QSS) as about one event per minute per participant. The rate is per participant, so a meeting with ten people would produce roughly ten events a minute, and the figure is approximate. Retention is 7 days via the Webhook Logs API. These delivery details are listed for the three products that QSS covers, which are Zoom Meetings, Webinars and Phone.